# Decision guide: getting bulky material to Claude at lower input cost

Large inputs drive much of the token bill on the Claude API. The right remedy depends on what kind of material it is.

**A photo or screenshot.** Downscale it before sending, to the smallest resolution the task tolerates. In the Claude Cookbook's "Cost Optimization on the Claude API" (August 9, 2026), the token counting endpoint put a 2048x1536 claim photo at 4,088 tokens and its 960x720 version at 928.

**A CSV or similar data file, when you need a computed result.** Keep the file out of the context window. Upload it with the Files API, mount it into the code execution tool, and let Claude run pandas on it inside the sandbox so that just the result comes back. A single aggregate drawn from a big file is the typical fit. Budget for one extra line item: the tool charges an hourly rate for sandbox container time once a free monthly allowance is used up. At small scale that charge is negligible, and under heavy use it should be tracked.

**A PDF.** Avoid rasterizing every page into the prompt. Upload the document and have Claude pull out only the pages or passages the question requires.

**Records behind your own tools.** Shape the tool so it returns little. A narrow accessor such as `get_policy(claim_id)` is preferable to a dump such as `get_all_policies()`. Scoping parameters like `limit`, `fields` and `date_range` let the model cut a result down before it enters context.

One case falls outside the sandbox approach. When an agent must read historical records in order to weigh them, and not merely total them, the full payload lands in context.